Making a harness append-only solves problems caused by history edits, but it cannot stop every omission of reasoning. A thinking block that came from a different account may be left out of a request to Claude Haiku 5.5, Claude Sonnet 5.5, Claude Sonnet 5.6, Claude Opus 5, Claude Opus 5.5, Claude Opus 5.6, or any Claude Fable or Claude Mythos model. The call succeeds, with an answer that lacks that block's reasoning. The Claude API can do this when the account that produced the block is no longer in good standing.